**I'm new to managing Claude Desktop. Can I put the shared settings at the computer level and a few extras at the user level?**

Keep them together. On macOS and Windows, all of a device's managed Claude Desktop keys belong in one location when you push the exported configuration through your MDM, and the machine location is the preferred one. On a Mac, that is the machine profile at `/Library/Managed Preferences/com.anthropic.claudefordesktop.plist`. On Windows, it is machine policy at `HKLM\SOFTWARE\Policies\Claude`. Splitting keys is especially harmful on Windows, where the app ignores user policy under `HKCU` entirely once machine policy is present.